The `/written-consent` skill in the corporate-legal plugin of Anthropic's claude-for-legal repository tells Claude to match a company's house resolution language exactly. Variants include "RESOLVED, THAT", "BE IT RESOLVED" and plain "RESOLVED". Claude is to use whichever appears in the precedent (the prior consent chosen as a base) or in the seed documents (the samples supplied for format). Once a form is in use, Claude is not to switch formats within the same consent.